`dashboard_webinars:read:admin` views all users' webinar information on the Zoom Dashboard. It is a classic OAuth scope, and the classic-scopes reference in the partner-built Zoom plugin for Claude (anthropics/knowledge-work-plugins) associates eight APIs with it: List webinars, Get webinar details, Get webinar participants, Get webinar participant QoS, List webinar participant QoS, List webinar participants QoS Summary, Get webinar sharing/recording details and Get post webinar feedback. QoS is short for quality of service.